**One Python definition for both the tool schema and the check**

A Python developer who wants the schema sent to the Messages API and the backend check to share one set of rules can get both from a single class. `model_json_schema()` produces the tool's `input_schema`, and `model_validate(call.input)` tests what Claude wrote. The class forbids extra fields through `model_config`, and the tool carries `"strict": True`. This is the Pydantic pattern for strict tool use, shown with other code left out at each `# ...`.

```python
class StampRequest(BaseModel):
    model_config = {"extra": "forbid"}
    # ...

stamp_tool = {
    # ...
    "input_schema": StampRequest.model_json_schema(),
    "strict": True,
}
stamp_request = StampRequest.model_validate(call.input)
```